Which parts of a Claude support chatbot need work before replies can appear progressively? There are two. The front end, where the customer reads the conversation, must be prepared to accept chunks of text as they come in, each one a fragment of the answer. The code that requests the answer from Claude must in turn obtain it in streamed form, and the tool for that job is the Anthropic Streaming API.